**`update_a_whiteboard_metadata`**

`update_a_whiteboard_metadata` is the tool on Zoom Whiteboard MCP, Zoom's MCP (Model Context Protocol) server for whiteboards, that updates a whiteboard's metadata. It is listed in the Whiteboard MCP tools reference of the Zoom plugin, a partner-built Claude plugin in Anthropic's knowledge-work-plugins GitHub repository. There it is marked as available on the Whiteboard MCP surface, with the instruction to validate its request schema before use.